An administrator comparing several linked organizations in a Claude Enterprise tenant might want each one's effective settings next to lists of members, roles, and directory groups. All of that can be obtained programmatically: the organizations, members, roles, and groups are enumerated, and the settings are read per organization. The calls need a Compliance Access Key with the relevant scope, and they go to Anthropic's Compliance API under `/v1/compliance/*`.